Isolating one project's Claude API spend from organization-wide reports requires that the project have its own API keys or workspace; if it has neither, that separation must be set up first. With it in place, filter by `api_key_ids[]` or `workspace_ids[]`. Restricting by product uses `products[]` with `messages_api`, `message_batches_api` or `managed_agents_api`.

```
GET /v1/organizations/analytics/cost
  products[]=message_batches_api
  api_key_ids[]=<key id>
```

The usage endpoint and the cost endpoint of the Usage and Cost Analytics API both accept these filters.